**Q: I'm looking at the Cloudflare Containers demo in anthropics/claude-quickstarts. If my Worker misses a webhook delivery, I assume that session's work is lost for good. Right?**

No, the next delivery picks it up. In this demo the `session.status_run_started` webhook is only a wake-up signal for the Cloudflare Worker. The work itself waits in the self-hosted environment's queue, and each delivery makes the Worker drain everything that is queued, not only the session that triggered it. One delivery that arrives therefore recovers any that were missed. If deliveries for two sessions never reach the Worker and a third does, the Worker handling the third also claims the two earlier sessions and starts their containers.